The `/summarize` slash command of the research-agent demo in Anthropic's anthropics/claude-agent-sdk-demos repository closes with the line "Use the report-writer subagent for professional formatting." A subagent is one of the specialized agents that this multi-agent research system coordinates. The instruction has Claude hand the formatting of the summary files to report-writer.